Handling Claude Fable 5.2 refusal fallbacks on the client side in Go involves two pieces: middleware and state kept per conversation. This approach applies outside the Claude API and Claude Models on Google Cloud (Anthropic managed). Both pieces come from the Anthropic Go SDK's `lib/betafallback`: a `BetaFallbackState` pointer passed to `WithBetaFallbackState`, and `BetaRefusalFallbackMiddleware` wrapped in `option.WithMiddleware`.

```go
// per-conversation state
betafallback.WithBetaFallbackState(&betafallback.BetaFallbackState{})

// registration; ... stands for the middleware's arguments
option.WithMiddleware(betafallback.BetaRefusalFallbackMiddleware(...))
```